# Test plan: a Python wrapper that degrades from fast mode

**Unit under test.** This function wraps Claude Messages API calls made with the Anthropic Python SDK, with fast mode requested through `speed="fast"` on Claude Opus 5.5.

```python
client = anthropic.Anthropic()


def create_message_with_fast_fallback(max_retries=0, max_attempts=3, **params):
    try:
        return client.with_options(max_retries=max_retries).messages.create(**params)
    except anthropic.RateLimitError:
        if params.get("speed") == "fast":
            del params["speed"]
            return create_message_with_fast_fallback(max_retries=max_retries, **params)
        raise
    except (
        anthropic.APIStatusError,
        anthropic.APIConnectionError,
    ) as error:
        if isinstance(error, anthropic.APIStatusError) and error.status_code < 500:
            raise
        if max_attempts > 1:
            return create_message_with_fast_fallback(
                max_retries=max_retries, max_attempts=max_attempts - 1, **params
            )
        raise
```

**Why retries are zero.** The SDK's default is up to two automatic retries of a fast mode `429`. Passing `0` surfaces the rate limit error at once so the fallback can start. It also disables SDK retries for overloaded and internal server errors, which is why the wrapper resends after them.

**Cases.** Exceeding fast mode's rate limits, ramp limits, or capacity returns `429` or `529`, so both codes need coverage.

| Simulated result | Expected behavior |
| --- | --- |
| Served at fast speed | The message is returned and `usage.speed` is `"fast"`. |
| `RateLimitError` with `speed="fast"` | `speed` is deleted and the call repeats. |
| `RateLimitError` without `speed` | The error is raised. |
| Other status below 500 | The error is raised with no resend. |
| `529` or `500` | The call repeats with `max_attempts - 1`. |
| `APIConnectionError` with `max_attempts=1` | The error is raised. |

**Ports to other SDKs.** Assert the matching option: `maxRetries` (TypeScript, PHP), `.maxRetries()` (Java), `MaxRetries` (C#), `option.WithMaxRetries()` (Go), or `.max_retries()` (Rust).